**Q: Agent teams and shared state both let agents work on their own. How do I tell which one I need?**

A: Ask whether the agents need each other's findings. In its April 10, 2026 post "Multi-agent coordination patterns," Anthropic recommends agent teams when agents work on separate partitions that don't interact, such as a codebase migration where each teammate handles one service and a coordinator combines results at the end. It recommends shared state, a store that all agents read and write, when work is collaborative and findings should flow between agents in real time, as in research synthesis. Once teammates need to communicate with each other rather than only share final results, shared state makes that more natural.